The Claude for Outlook model menu comes from a built-in list on Bedrock direct, Vertex AI direct, and LLM gateways that use `gateway_api_format: bedrock` or `vertex`. If every model in the menu fails, confirm that at least one of them is enabled in the account or project that serves the requests. On a gateway, also confirm that it routes that model's ID. Then choose that model in the menu.